An MBA intern has a range for today's market size, $15-22bn, and a range for annual growth, 16-17%. He must check a six-year forecast built from them and isn't sure which size to start from.

He should start from the middle. The Calculation Verification Reference, part of the pitch-deck skill in the Pitch Agent plugin of Anthropic's anthropics/financial-services repository, builds a projection consensus by applying the consensus CAGR (compound annual growth rate) to the midpoint of the size range. Its example:

```
Size range: $15-22bn → Midpoint: $18.5bn
CAGR consensus: 16-17%
At 16%: 18.5 × (1.16)^6 = $45.1bn
At 17%: 18.5 × (1.17)^6 = $47.5bn
Consensus projection: $45-48bn
```

The single $18.5bn midpoint is compounded for 6 years at each end of the growth range. The two results, $45.1bn and $47.5bn, become the bounds of the $45-48bn consensus projection.